# Design note: safety checks on external pages in Claude Desktop's Browser pane

In the Code tab of Claude Desktop, Claude verifies an app in the Browser pane by taking screenshots, inspecting the DOM, clicking elements and filling forms. It uses those same tools to read and interact with external pages, where two additional safety checks apply.

**Check one reviews actions.** When auto mode is available for the session, its safety classifiers examine Claude's write actions on external pages, such as typing.

**Check two reviews sites.** A permission card can ask you to approve a new site before Claude uses it. Each allow option has a different scope and lifetime, and a card shows up to two of them beside **Deny**:

| Option | What it approves | When it ends |
|---|---|---|
| **Allow once** | The page Claude is on or opening in a Browser pane tab | The tab reloads or loads another page |
| **Allow for this session** | That site, in this session | After up to 24 hours, or sooner when you quit the app or archive the session |
| **Always allow** | That site, saved on your device | You revoke it in Settings |

**Sensitive sites are an exception to the permission mode.** The card for unapproved sites appears outside Auto and Bypass permissions modes. Financial, high-risk and internal company sites are treated differently: Claude might request approval in those two modes as well, and sometimes for each action.

**Approval has fixed limits.** Approving a site doesn't let Claude purchase items, create accounts or bypass CAPTCHAs without your input. The pane uses the same safety model as the Claude in Chrome extension.